An application that picks a different Claude API key for certain calls should check how it does so before adopting API version `2026-10-21`. In the Python, TypeScript, Go and PHP SDKs, putting the second key in `X-Api-Key` on the request adds it beside the client's key, and both are sent. Python code overrides `Authorization` for that call instead, and Go code uses a dedicated option.

```python
# Sends both keys
extra_headers={"X-Api-Key": other_key}

# Sends other_key
extra_headers={"Authorization": f"Bearer {other_key}"}
```

The Go option is `option.WithAPIKey(otherKey)`.